Sometimes the opening lines of an agent's answer never reach a translation agency's dashboard. The developer's code posts the request first and begins listening for replies a moment later.

That order is the cause. The event stream of a Claude Managed Agents session delivers only events that occur after the stream opens, so anything the agent emits in the gap is missed. The fix is the stream-first pattern: open the stream, then send the message while it is live. In the Python SDK:

```python
with client.beta.sessions.events.stream(
    session_id=session.id,
) as stream:
    client.beta.sessions.events.send(
        session_id=session.id,
        events=[{"type": "user.message", "content": [{"type": "text", "text": "Translate the brochure"}]}],
    )
    for event in stream:
        ...  # process events
```

A stream can also fail, or end with no error before the turn is over, so the dashboard should reconnect until it reads the status that ends the turn.